# Decision guide: filling in Claude Code's MCP allowlist and denylist

Claude Code has two settings that filter which configured MCP servers may load: `allowedMcpServers` and `deniedMcpServers`. An administrator makes three decisions when using them.

## Should the list be unset, empty, or populated?

For `allowedMcpServers`, all three states differ:

- **Unset**, the default, blocks nothing.
- **`[]`** allows no servers.
- **Populated** allows only the servers that match an entry.

In the empty and populated states, servers that skip the allowlist check still load. Servers provided through the `managedMcpServers` setting are one such group. Writing `[]` as a placeholder is therefore a real policy change, not a neutral value.

For `deniedMcpServers`, unset and `[]` mean the same thing, which is that no server is blocked. Only a populated denylist blocks anything, and it blocks the servers that match.

## Which key identifies the server?

Every entry is an object with exactly one key.

| Server | Key | How it matches |
| :- | :- | :- |
| HTTP or SSE | `serverUrl` | The remote URL, exactly or with `*` wildcards |
| Stdio | `serverCommand` | The exact command and arguments that start it |
| Either type | `serverName` | The user-assigned label, exactly, with wildcards not expanded |

Because users choose labels freely, `serverName` is not a security control; prefer the other two keys in a managed allowlist when limiting what runs.

## Do command-line flags need separate handling?

Both lists also apply to servers that a user passes with `--mcp-config`. The exception is in-process entries of `type: "sdk"`, which the lists don't filter. Adding `--strict-mcp-config` gives no way around either list.